# Worked example: following "@report.pdf" from the keyboard to Claude

A CLI application is connected to a Model Context Protocol (MCP) server that exposes documents as resources, which are pieces of data addressed by URI and meant for inclusion in prompts. A developer tests it with the question "What's in the @report.pdf document?"

**Finding the document.** The CLI should display the available resources in an autocomplete list and allow one to be selected. The application does not talk to the server itself. It relies on the MCP client, which bridges the application and the server and takes care of communication and data parsing. On this server, when the client sends a ReadResourceRequest for `docs://documents`, the server replies with a ReadResourceResult that lists the document names. The developer picks `report.pdf`.

**Fetching the content.** The system should now retrieve the document automatically. The application asks the MCP client for the resource at `docs://documents/report.pdf`, and the same pair of messages is exchanged with the new URI: a ReadResourceRequest goes out and a ReadResourceResult comes back. The text of this resource reads:

```
The report details the state of a 20m condenser tower
```

**Building the prompt.** The application includes that text directly in the prompt it sends to Claude, along with the developer's question.

The test passes when all four behaviors are present: resources appeared in autocomplete, one could be selected, its content was fetched with no manual step, and that content became part of the prompt.